RAG-enabled projects in Claude, which use retrieval augmented generation on Pro, Max, Ultra, Team, and Enterprise plans, work best with comprehensive and well-grouped content. One recommended practice is to add all relevant documents and files upfront, since the more context Claude can access, the better it can assist. Another is to keep related documents in the same project, which enables Claude to draw connections between different sources.